# Timeline: Carrying Settings From the Zoom Main Client Into a Meeting

The partner-built Zoom plugin in Anthropic's knowledge-work-plugins repository documents a pre-meeting setup pattern for Zoom Apps. It rests on the fact that one app can have two instances running simultaneously, one in the `inMainClient` running context and one in `inMeeting`. A running context is the surface of the Zoom client where an instance is loaded.

**Before the meeting.** The main client instance is always available. It runs in the main Zoom window, a place used for dashboards, settings and pre-meeting setup. The user configures settings here and the instance stores them in state. It can call `getUserContext()`, but it has no meeting context, participants or sharing, and `getMeetingContext()` will fail.

**The user opens the app in a meeting.** This action creates the meeting instance.

**The instances connect.** Each one calls `connect()` and listens for `onConnect`:

```javascript
await zoomSdk.connect();

zoomSdk.addEventListener('onConnect', (event) => {
  console.log('Connected to other instance');
});
```

**The meeting instance asks.** Once `onConnect` fires, it sends `postMessage('getSettings')`.

**The main client instance answers.** It receives the request through `onMessage` and posts the stored settings back:

```javascript
await zoomSdk.postMessage({ type: 'settings', data: mySettings });
```

**The meeting instance applies the settings.** Its `onMessage` listener parses `event.payload` as JSON and acts on the message type:

```javascript
zoomSdk.addEventListener('onMessage', (event) => {
  const { type, data } = JSON.parse(event.payload);
  if (type === 'settings') {
    applySettings(data);
  }
});
```

At the end of the sequence, choices made in a window with no Meeting APIs have been applied to the meeting by the instance that runs inside it.